**Before and after: measurable changes in Claude Code 2.1.326**

Many improvements in version 2.1.326 of Claude Code, Anthropic's agentic coding tool, can be set against the earlier behavior.

| Area | Before | In 2.1.326 |
|---|---|---|
| Context used by `/update-config` in the terminal | 93,000 tokens | About 13,000 tokens |
| Time a long Claude in Chrome `browser_batch` call has to answer | 90 seconds | 150 seconds |
| First turn of a new Claude Desktop session | Waited up to 500 ms for local MCP servers whose tools load on demand | No longer waits for them |
| A session's first Bash command on Windows | Slower | Faster by about a second |
| Hook failures in the transcript | Grey | Red |

Some rows come with related changes. The longer `browser_batch` window means that fewer finished results are lost. Alongside the smaller `/update-config`, a rejected settings edit now quotes only the changed settings.

The hook display changed beyond one color. A hook that stops Claude is shown in yellow, and the reason appears under hook failures, blocks and timeouts. When a PreToolUse hook, which answers a tool call, exits 127, the error now says that its check may not have run. When more than one hook answers the same tool call, a PreToolUse hook's `updatedInput` rewrite now runs in more cases.

One CPU saving has a threshold. It applies when more than 20 subagents are running: the token counts of background agents whose transcript isn't open then update every 5 seconds.